Pulse metrics and their definitions are the subject of three tools in a Claude marketplace connector. One is named for listing all definitions, `list-all-pulse-metric-definitions`. Another is named for listing definitions from definition IDs, `list-pulse-metric-definitions-from-definition-ids`. The third, `list-pulse-metrics-from-metric-definition-id`, is named for listing metrics from a metric definition ID. The connector that provides them is the Tableau plugin for Claude, made by Tableau.